An online marketplace sends long product listings to the Claude API and gets back one short category label per call. Changing effort on its old model made little difference. The engineer planning a cheaper migration has heard that a stronger model at low effort often wins, and doubts this applies to her.

Her workload is input-heavy, single-shot and effort-flat, the exception class in an eval-driven cost search. Here per-token price dominates. The staircase walk, which steps down a model tier after a pass and up in effort after a fail, still enters at the usual cell: the highest cost-plausible new-generation tier at low effort. What changes is the forecast. She should expect to step down tiers quickly, and she should reserve her repeated eval runs for the bottom rows of the grid.